**Q: I use Claude Code in the terminal and in VS Code. Plugins work in both, right? And how do I install one?**

Yes, they work in both. When Anthropic launched Claude Code plugins in public beta on October 9, 2025, it said they work across the terminal and VS Code. A plugin is a custom collection of slash commands, agents, MCP (Model Context Protocol) servers, and hooks, and installation happens directly within Claude Code through this command:

```
/plugin
```

That command also provides the `/plugin` menu, where you browse and install plugins from a marketplace (a curated collection of plugins) that you have added.